Aiko writes grant applications at a nonprofit that uses Claude's Team plan, with Publishing set to "Requires review." Yesterday she submitted a workflow for everyone to use. This morning she spotted a wrong funder name, fixed it in her copy, and assumed the director would see the correction when approving it.

The director won't. Reviewers of a skill or plugin submission in a Claude organization look at a fixed version: exactly what was submitted, and nothing edited afterward. Aiko may keep working on her own copy as much as she likes, but those edits stay with her.

To get the corrected funder name to her colleagues, she has to submit a new version, and that version has to be approved as well. The same rule protects the director, since what he reads on the "Requests" tab is what the organization receives.